**Checking a Claude Code plugin before installing it**

Three questions about a plugin can be answered before it is installed in Claude Code. What it contains (commands, agents, skills, hooks and MCP/LSP servers) has appeared on the Discover and Browse screens since 2.1.145. How recently it was updated has been visible in the browse and discover panes since 2.1.144. How much context it is projected to cost, estimated in tokens per turn and per invocation, has been in the marketplace browse pane since 2.1.143. All of this is reached through the `/plugin` command.